Month end has arrived, and a bookkeeper at a catering company faces a card payment that belongs partly to one event and partly to another, along with a supplier record that needs upkeep. The company's cards come from Pliant, a corporate card and spend management platform, and she can do this work through the Pliant connector for Claude. Two of its feature areas apply. Transactions lets users comment on, categorize, assign and split transactions, so the shared payment can be split and given an explanatory comment. Accounting lets users maintain suppliers, projects, categories and VAT rates, which covers the supplier record. Since these are changes to Pliant data, the listing says they require her approval, and they stay within her existing Pliant permissions.